Asked to reorder printer toner, an office-supplies assistant looks up the printer model and then goes quiet. Its Java code handles one round of function requests with an `if` statement and treats the next reply as final.

With the Anthropic Java SDK's beta types, the fix is a `while` loop, because Claude (`Model.CLAUDE_OPUS_5_6` in this app) can ask for more tools after it gets results. Keep a single `MessageCreateParams.Builder`, append each turn to it, and call `build()` again for every request:

```java
BetaMessage response = client.beta().messages().create(createParamsBuilder.build());

while (response.stopReason().map(BetaStopReason.TOOL_USE::equals).orElse(false)) {
    List<BetaContentBlockParam> toolResults = runTools(response);

    createParamsBuilder
        .addMessage(response)
        .addUserMessageOfContentBlockParams(toolResults);

    response = client.beta().messages().create(createParamsBuilder.build());
}
```

`runTools` stands for the app's own method, which executes the requested tools and returns one `tool_result` per `tool_use` block. The loop ends once the stop reason is absent or anything other than `BetaStopReason.TOOL_USE`.